**Recommendation and decision in the `customer-inquiry-intake` skill**

Claude for Manufacturing is a plugin in the GitHub repository anthropics/claude-plugins-official. Its `customer-inquiry-intake` skill includes a bid/no-bid reference, which guides Claude in advising whether a plant should quote a customer's request. The fourth step of that reference is titled "Recommend, never decide".

Step 4 allows two outputs, `bid` and `no_bid`. Either one comes with reasoning written for the estimator, the person who prices jobs at the plant, so that they can read it and disagree with it.

The skill tells Claude never to assert a no-bid as a decision. The reason given is the limit of what the skill can see. It has no knowledge of the plant's relationship with this customer. It cannot see the strategic reason to take a marginal job, and it was not part of the conversation somebody had at a trade show last month. In the reference's words, "It knows what is in the data, and the data is not all of it."

Constraint violations are the points where a request falls outside what the plant can build, such as a tolerance tighter than the plant has demonstrated. The skill keeps these on a list of their own, and a `bid` may be returned with violations still on that list. A result of that kind does not add a new category to the output. It counts as a bid with reasoning, and the set of possible recommendations remains `bid` and `no_bid`, with no third type between them.